A correctly written `web_fetch` tool entry can still cause a Messages API request to fail. If the response is a 400 `invalid_request_error` saying web fetch is not enabled, an admin has switched the tool off for the organization. Admins can also, when the tool is left on, define domains that are allowed or blocked. Both settings live in the Claude Console on the Capabilities page (https://platform.claude.com/settings/capabilities).